Kwame administers Claude Code for a robotics startup. His allowlist said "all Sonnet models", and he appended one older version to be sure it stayed available. Engineers then reported that the newer Sonnet models were no longer selectable. His setting:

```json
{
  "availableModels": ["sonnet", "claude-sonnet-4-5"]
}
```

In Claude Code, `availableModels` restricts which named models users can switch to, and a family entry such as `sonnet` acts as a wildcard. Within the effective list, an entry naming a specific model in a family, whether a version prefix or a full model ID, disables that family's wildcard. With the list above, users can pick only the model IDs that `claude-sonnet-4-5` matches, not every Sonnet model. To permit the whole family, Kwame removes the specific entry and keeps `sonnet`. To permit chosen versions, he lists each one.